`id` is the field to deduplicate on when ingesting the Activity Feed from Anthropic's Compliance API. The feed should be handled as at-least-once: paginate correctly and every activity arrives one or more times. Repeats come from retries. If a request sequence fails partway and the client tries again, activities that were already written to storage can be delivered a second time. Comparing each incoming activity's `id` with the stored ones lets the client discard those repeats.